After switching a veterinary clinic's scheduling agent to `claude-opus-5-5`, a developer finds that the little comments the agent used to make before each calendar lookup no longer appear in its `text` blocks.

On the Claude API these comments are progress updates (beta), the short notes Claude writes between tool calls. Nine models write them as `thinking` blocks: Claude Fable 5.2 (`claude-fable-5-2`), Mythos 5.2 (`claude-mythos-5-2`), Fable 5.1 (`claude-fable-5-1`), Mythos 5.1 (`claude-mythos-5-1`), Fable 5 (`claude-fable-5`), Opus 5.6 (`claude-opus-5-6`), Opus 5.5 (`claude-opus-5-5`), Sonnet 5.6 (`claude-sonnet-5-6`) and Sonnet 5.5 (`claude-sonnet-5-5`). Other models put such notes in `text` blocks.

The scheduling app therefore reads `thinking` blocks. It also needs a setting that returns their text, such as thinking `display: "updates"` with the `thinking-display-updates-2026-08-18` beta, because the default `"omitted"` leaves them empty.